A logistics company uses Claude Platform on AWS, which offers the Claude API on Anthropic-managed infrastructure with AWS billing and IAM authentication. Its developers are designing a shipment-exception system on Claude Managed Agents. They want several agents working together, event notifications pushed to their backend, and tool execution in an environment they host.

All three pieces have been available on Claude Platform on AWS since May 29, 2026. Multiagent orchestration covers the cooperating agents. Webhooks cover the notifications. Self-hosted sandboxes cover tool execution outside Anthropic's infrastructure.

Because access on this platform goes through IAM, the permissions need attention as well. The May 29 release came with new IAM actions and a managed policy named `AnthropicSelfHostedEnvironmentAccess`. The company's AWS administrators should review both when granting the system its permissions.